# How to Load and Check a Claude Code Plugin on Version 2.1.129

These steps use features that arrived in Claude Code 2.1.128 and 2.1.129.

**1. Load the plugin.** The `--plugin-dir` flag accepts directories, and since 2.1.128 it also accepts `.zip` plugin archives. If the archive lives at a URL, use the `--plugin-url <url>` flag added in 2.1.129, which fetches the `.zip` for the current session:

```bash
claude --plugin-url <url>
```

**2. Check the manifest.** As of 2.1.129, a plugin manifest should declare `themes` and `monitors` under `"experimental": { ... }`. Declarations left at the top level still work, but the validator warns about them:

```bash
claude plugin validate
```

**3. Look at the MCP servers.** Run `/mcp`. Since 2.1.128 it shows the tool count for every connected server and flags any server that connected with 0 tools. Also check the server names: 2.1.128 reserved the name `workspace`, and an existing server that uses it is skipped with a warning.

**4. Decide how visible each skill should be.** The `skillOverrides` setting began working in 2.1.129 and has three values. With `off`, a skill is hidden from the model and from the `/` menu. With `user-invocable-only`, it is hidden from the model only. With `name-only`, its description is collapsed.